A museum's developer has Claude drafting exhibit guides. The drafts drift from house style, and there is no program that could test them, only a written style guide.

An Agent Skill (instructions in a `SKILL.md` file that Claude reads when relevant) can run a validation loop with no code. The style guide serves as the validator, and Claude performs the check by reading it and comparing the draft:

```markdown
## Content review process

1. Draft your content following the guidelines in STYLE_GUIDE.md
2. Review against the checklist:
   - Check terminology consistency
   - Verify examples follow the standard format
   - Confirm all required sections are present
3. If issues found:
   - Note each issue with specific section reference
   - Revise the content
   - Review the checklist again
4. Only proceed when all requirements are met
5. Finalize and save the document
```

Step 3 sends every revision back through the checklist, and step 4 holds the guide back from being saved until nothing remains open.